The "OAuth endpoints and parameters" reference for Claude Platform OAuth (beta) lists the values that requests use, in request order, but it isn't the last word on sign-in. Sign-in requests draw on it together with a second reference, "Sign-in scopes, tokens, and claims". Wherever the two give different values or rules for a sign-in request, the sign-in reference is the one to follow.